# Exercise set: five tool catalogs, five verdicts on Claude's tool search

With standard tool calling on the Claude Messages API, every tool definition enters the context window up front. The tool search tool instead lets Claude find and load definitions on demand. Decide which approach suits each application, then check the answers.

1. A calendar assistant has six tools and no plans for more.
2. An analytics app's tool definitions add up to 14k tokens.
3. A gateway combines several MCP servers and exposes 260 tools.
4. A team adds tools every sprint, and its evaluations show wrong-tool picks rising with each addition.
5. A developer running an agent on Managed Agents wants to add the tool search tool to it.

## Answers

**1. Standard tool calling.** Catalogs under 10 tools are better served without search. The same verdict applies when each request uses every tool, or when all definitions together come to less than 100 tokens.

**2. Tool search.** Definitions above 10k tokens are enough reason, and meeting any one of the criteria justifies adoption.

**3. Tool search.** The catalog passes the 10-tool mark, and it also fits the case of aggregating multiple MCP servers with 200+ tools.

**4. Tool search.** Two criteria apply here: a library that grows over time, and selection accuracy that declines as tools are added.

**5. Not possible there.** Managed Agents does not provide tool search. The feature belongs to the Messages API at `/v1/messages`, where every model supports it, so the developer would need to call that endpoint to use it.